An engineer who has already built a loop where a model drafts a proof, checks it and revises it asks what a packaged competition solver could add. The math-olympiad skill in Anthropic's claude-plugins-official repository answers by naming six features that it says distinguish it from generic verify-and-refine:

1. Dual context isolation: verifiers see neither the solver's thinking nor other verdicts.
2. Pattern-specific attacks: verifiers hunt for particular known mistakes.
3. An asymmetric vote with a pigeonhole exit: 4 verifiers confirm, 2 refute, and launching stops once the result is decided.
4. A specification-gaming check first, asking "is this the intended interpretation?"
5. Calibrated abstention: it will say "no confident solution" and give partial results.
6. A separate presentation pass that polishes an already verified proof.

The engineer can compare his own loop against each item.